Citations on Claude Platform, the feature that returns document passages supporting Claude's claims, involve the developer, the API and Claude in turn. The developer includes documents in a supported format (PDF, plain text or custom content) and sets `citations.enabled=true` on each one. The API next processes them into chunks, the units that define the minimum citable size. Claude then responds with citations that reference specific locations in those documents.